**Annotated session: reading the probe before reading the score**

The script `drop_block_probe.py` replays captured Claude API requests to find preserved-thinking breaks, the cases where a `thinking` block's recorded conversation differs from what is now sent. This session tests a travel-planning agent on Claude Fable 5.1.

```text
python3 drop_block_probe.py captures/ --dry-run
```

*Note 1.* Nothing is sent. The figure to read is the number of thinking blocks the probe will replay. It comes first on every run, because a clean result is more safely blamed on the slice than credited to the harness. Here the number is very low.

*Note 2.* The probe also prints the model ids in the capture. They show Claude Fable 5.1, the intended model, so a wrong-model capture is ruled out.

*Note 3.* The third safeguard is a warning for any conversation whose maximum replayed-thinking count is zero. Most of these conversations have nothing to replay and would fall under it.

*Diagnosis.* The captured prompts are one-line questions. An adaptive-thinking model may skip thinking on a short turn, which Claude Fable 5.1 frequently does at default effort.

*Remedy.* A new capture is recorded for the test. There are two ways to get thinking into the assistant turns: harder tasks, such as multi-city itineraries with conflicting constraints, or a higher `output_config.effort` during capture (`"max"` when the model is Claude Fable 5.2). This session uses harder tasks and leaves the rest of each request as production sends it.

```text
python3 drop_block_probe.py captures/ --yes --json probe.json
```

*Note 4.* This replay is billed, so it runs only after a second dry run shows thinking on most turns.